**Q: Can someone show a complete, small example of a saved Claude Code workflow script?**

This dynamic workflow audits route handlers, and it has the shape of a file saved in `.claude/workflows/`:

```javascript
export const meta = {
  name: 'audit-routes',
  description: 'Audit every route handler for missing auth checks',
}

const found = await agent('List every .ts file under src/routes/.', {
  schema: { type: 'object', required: ['files'], properties: { files: { type: 'array', items: { type: 'string' } } } },
})

const audits = await pipeline(found.files, file =>
  agent(`Audit ${file} for missing authentication checks.`, { label: file }),
)

return audits.filter(Boolean)
```

The `meta` block names and describes the workflow. The first `agent()` call spawns one subagent, and its `schema` makes it return JSON containing a `files` array of strings. Next, `pipeline()` runs one auditing subagent per file, passing the file name as `label`. The closing `.filter(Boolean)` removes `null` entries left by agents that were stopped or hit an unrecoverable API error.